A developer who wants to spend time building an application, and leave the infrastructure to someone else, needs a provider that takes over four jobs: building, deploying, networking and scaling. One provider in the Claude Marketplace says it does all four, starting from either the developer's own code or a chosen template, on infrastructure it operates itself. That provider is Railway, by its own description an all-in-one intelligent cloud for developers.